**Applying for Enterprise Frontier Safeguards (EFS)**

Enterprise Frontier Safeguards (EFS), Anthropic's offering that combines zero data retention (ZDR) with misuse-detection safeguards, has two entry routes. Companies can now apply using the form in the Verification Portal. Individuals can register their interest through the form at https://claude.com/form/enterprise-frontier-safeguards. Anthropic warns there that completing the form does not guarantee an organization access to the controls, and it asks customers to reach out to their account team for more information.